"Share projects with this group" is a setting in a group's visibility settings that an admin must turn on before a Claude project can be shared with that group (Enterprise plans, beta). Once it is on, a user clicks "Share," types the group name in the "Add people or groups" field, and selects the group, which appears with a group icon and the label Group. The user then chooses "Can view" or "Can edit" and clicks "Share." A newly visible group can take a few minutes to appear in the picker, and access changes can take up to five minutes to apply.